# Glossary for MCP tunnel repairs in Claude Enterprise

**Setup.** The component that, on Docker Compose, writes its certificate authority (CA) and the proxy's server certificate. Once a rerun passes, you complete whatever install or procedure it interrupted. If there was none, you check whether to switch to a CA that setup added.

**Setup token.** A token that setup can need, such as when adding its CA to the tunnel. If one is needed and no valid one exists, run setup with a new token instead of simply repeating the run.

**Connect token.** The token you store again while rebuilding a lost Docker Compose `data/` directory without a backup. Store it, but don't start the stack at that point. When the token is new, an Owner revokes the old one as the rebuild's final step.

**`data/`.** The Docker Compose directory that setup writes to. A rebuild with no backup begins by creating it with mode 0700, owned by user and group 65532:

```bash
sudo install -d -m 0700 -o 65532 -g 65532 data
```

Both containers are created again after setup passes or after the certificate copy. That step is skipped if switching to a CA that setup added already recreated them.

**Your own server certificate.** The certificate option under which setup never runs. Deploying with `kubectl apply` requires it.

**Research preview tunnel.** A tunnel whose claude.ai page displays a **Beta** badge or **Beta token**, or lacks a **Connect tokens** section. Setup repair steps cover it only on release 3.0.0 or later. An earlier release goes through the upgrade from research preview, or you contact your Anthropic account team.